Access should follow the person rather than the channel: Anthropic says this is what most organizations want, and why they deliberately attach few connectors, meaning links to outside tools, to a Slack channel. That short, admin-chosen list used to be everything Claude could reach in a channel. The restriction held in Claude Tag until personal connectors were announced on September 24, 2026.